`client.organization.federation.rules.create()` in the Anthropic Python SDK creates a Workload Identity Federation (WIF) federation rule, which binds an issuer (`fdis_...`) to a service account (`svac_...`). The call needs an `org:admin` OAuth token. This rule, `gha-deploy`, lets GitHub Actions deploys from the main branch act as the target service account:

```python
client = anthropic.Anthropic()

rule = client.organization.federation.rules.create(
    name="gha-deploy",
    issuer_id="fdis_01ABCDEFabcdef0123456789XY",
    match={
        "subject_prefix": "repo:my-org/my-repo:ref:refs/heads/main",
        "claims": {"repository_owner": "my-org"},
    },
    target={
        "type": "service_account",
        "service_account_id": "svac_01ABCDEFabcdef0123456789XY",
    },
    workspace_id="wrkspc_01JwQvzr7rXLA5AGx3HKfFUJ",
    oauth_scope="workspace:developer",
    token_lifetime_seconds=600,
)

print(f"id: {rule.id}")
print(f"name: {rule.name}")
```